Sometimes a single Claude Managed Agents (beta) session that is already running needs different tools or MCP servers, while the agent it references should stay as it is. The fields involved are `tools` and `mcp_servers`, and the call that changes them for that session alone is `sessions.update()`. Vaults have to be planned earlier, since `vault_ids` can be attached at session creation only.